**One agent that someone watches, one that runs overnight**

A public library's developer runs two Claude Opus 5.6 coding agents through the Claude API. Staff watch one of them patch the catalog website. The other tidies import scripts at night with nobody present. Both tend to call tools without saying what they intend, and she wonders whether both need fixing.

That behavior is known: in agentic coding, Claude Opus 5.6 can start on tool calls before stating a plan. A system prompt passage that asks for a one- or two-sentence plan up front, plus short updates during the work, addresses it. In Anthropic's testing, the model reliably gave its plan first once prompted this way, and it used about 10 percent more output tokens.

With that figure, she adds the passage to the agent that staff watch and leaves the overnight agent's prompt alone.